The `--base-url` flag and the `ANTHROPIC_BASE_URL` variable both change the host to which the Anthropic CLI (`ant`) sends Claude API requests. The variable has a condition attached. Starting with `ant` 2.17.0, a request that includes `--profile <name>` ignores `ANTHROPIC_BASE_URL`. When the profile is chosen through the `ANTHROPIC_PROFILE` variable instead, `ANTHROPIC_BASE_URL` continues to apply.